**Reducing Claude Code's resource use on a large codebase**

To bring down Claude Code's memory usage on a large codebase, context size can be reduced by running `/compact` on a regular basis. Closing the tool and starting it again between major tasks is a second measure. A third is listing build directories such as `node_modules/`, `dist/`, `build/` and `.next/` in the project's `.gitignore` file. All three recommendations come from the Performance Issues part of `troubleshooting.md` in Anthropic's GitHub repository `anthropics/claude-code-monitoring-guide`.